**Q: I assumed every error code starting with `cmek_` on the Claude API's skill version upload was a 400, so I handle them all in one branch for that status. Did I miss anything?**

You missed one. On the beta Create Skill Version endpoint (`POST /v1/skills/{skill_id}/versions`), the code `cmek_context_unavailable` is returned with HTTP status 503. The other two codes with that prefix, `cmek_key_disabled` and `cmek_key_network_blocked`, are returned with HTTP status 400.

A branch that runs only for 400 responses will never see `cmek_context_unavailable`. Check `error.details.error_code` in the response body for 503 responses too. Among this endpoint's six specific error codes, `cmek_context_unavailable` is the only one paired with status 503.